# Remote and terminal work in Claude Desktop's Code tab

The Code tab in Claude Desktop can run coding sessions on a remote machine over SSH. Two releases in late June 2026 added tools for those sessions and for terminal work in general.

## SSH sessions

The first step came in v1.15962.0 (2026-06-25), which added "Open in VS Code", "Open in Cursor" and similar actions to SSH sessions. They appeared in five places: the file panel, the file tree, the plan panel, the titlebar and the sidebar. Five days later, v1.17377.1 (2026-06-30) gave SSH sessions an integrated terminal pane and inline image previews in the transcript, which is the running record of the conversation.

## The Terminal pane

Version v1.17377.1 also added a right-click menu to the Terminal pane with three items: Copy, Paste, and Attach selection as context. A developer who saw an error in terminal output could select it and use the third item to attach that text as context.

## Worktree setup

A worktree is a separate Git checkout in which a session does its work, and creating one can be slow on a large repository. From v1.17377.1, the Code tab showed step-by-step progress while a session's worktree was being set up. A Stop button let the user cancel a long checkout.

## Secrets in the transcript

The 2026-06-30 release changed how credentials were displayed as well. The Code tab's transcript masked API keys and tokens by default, and clicking the eye icon revealed them.